# How to run the Sentry triage Managed Agents quickstart once, from setup to cleanup

These steps follow the instructions that the quickstart's CLAUDE.md (in `managed-agents/sentry` of anthropics/claude-quickstarts) gives Claude for setting up the scheduled Sentry triage agent.

**1. Choose the target.** Claude lists the Sentry organizations and projects that the user can access, using the installed Sentry plugin, and asks the user to pick one. It is told never to guess. When the plugin's `sentry` MCP server is not authenticated, Claude asks the user to run `/mcp` and sign in.

**2. Run the four commands in order.**

```
uv sync
./agents/setup.sh --org <slug> --project <slug>
uv run python deploy.py
uv run python run_now.py
```

The `<slug>` placeholders stand for the organization and project chosen in step 1. During `setup.sh`, Claude stops while the user approves access in the browser. On Sentry's screen, only **Inspect Issues & Events** and **Seer** stay checked.

**3. Check the result in three places.** Claude is to read the `credential: validation status` line that setup prints, look for any `session.error` from the run, and inspect the downloaded report.

**4. Decide what happens to the schedule.** The quickstart runs on a cron schedule, and CLAUDE.md tells Claude not to leave that schedule active without asking the user. If the exercise was a disposable evaluation, one command removes everything:

```
uv run python teardown.py
```